**Getting from a document to an answer from Claude**

To have Claude answer a question using the most relevant part of a document, a developer splits the text into chunks, turns each chunk into a numerical embedding, and saves those embeddings in a vector database. Once a question arrives, it is embedded too, the closest stored embeddings are found, and a final prompt goes to Claude. These six stages (chunk, embed, store, embed the query, search, prompt) make up the complete retrieval-augmented generation pipeline, or RAG, as Claude Academy's "Building with the Claude API" course teaches it.